A trainee in utilization management notices that a request lists several diagnoses, and only one appears among the conditions the policy covers. He asks his supervisor how the review presents the others and which diagnosis has to match.

His supervisor points to the Code Alignment Check, Step 7 of the Intake & Assessment subskill in the Prior Authorization Review skill from the anthropics/healthcare GitHub repository. After the submitted ICD-10 diagnosis codes are compared with the policy's covered codes, the skill tells Claude to display a code alignment summary. That summary shows which codes match the policy's covered indications and which are secondary or comorbidity codes. Claude is also told to confirm that the primary diagnosis is covered. The trainee can read the summary to see each code's role, and then look for the confirmation about the primary diagnosis.